A maintainer has reworded one sentence in a tool's description and asks what else must happen before the change is ready.

In the anthropics/commerce-agents repository, a change to prompt text, a tool description, a skill or a fence notice requires re-deriving `system.md`. That file is derived, and it sits in each role's manifest directory under `managed-agents/`. The script `scripts/check.py` compares them.

The repository's `CLAUDE.md` gives two verification commands:

```bash
ruff check . && ruff format --check . && pytest && python scripts/check.py
python scripts/verify_all.py          # adds deploy dry runs and web builds
```

The first line runs the `ruff` lint and format checks, the `pytest` suites and the comparison script. The second adds deploy dry runs and web builds. The maintainer re-derives `system.md` first and then runs the checks.